**Factory and the problem of the whole software lifecycle**

Factory, a company founded in 2023, states its mission as bringing autonomy to software engineering. According to Anthropic's Factory case study, it builds AI-powered systems called "Droids," uses Claude to power them, and applies them to labor-intensive tasks throughout the software development lifecycle.

The reasoning behind the product comes from Eno Reyes, Factory's CTO and Co-Founder. He observed that growth erodes consistency: "As software is built and companies grow, organizational structure and engineering practices become inconsistent. It leads to bottlenecks and slowdowns." In his view, existing tools did not address this. "There really wasn't any one tool or system that could handle the ambiguity required to navigate the entire software lifecycle, especially one that scaled with the organization," he said.

Scale is relevant because of who Factory serves. Its customers are enterprises, typically organizations with hundreds to thousands of engineers.

Factory's answer was to create autonomous systems that understand and navigate large-scale software development. A Droid uses AI to analyze a codebase, make decisions and execute tasks with minimal human intervention. The range of work is wide. At one end are code review and documentation, and at the other are end-to-end coding tasks such as refactors, migrations and feature requests.

Systems of this kind depend on the models underneath them. Factory needed AI models capable of complex reasoning, planning and decision-making, and it found them in the Claude 3 model family, which it chose for building its Droids.